The triage memo of `/ip-legal:takedown --respond`, in Anthropic's claude-for-legal ip-legal plugin, records a first-pass assessment of a received DMCA takedown at:

```
<matter-folder>/takedown/inbound/<slug>/triage.md
```

Its template covers the notice, the assessment, options, deadlines and immediate actions (legal hold, business impact, matter logged, counsel assigned). It is marked attorney-client and/or work-product material, not to be forwarded outside the privilege circle or attached to counter-notice submissions without scrubbing. The memo is labeled triage, not a legal merit opinion, and its recommendation carries the tag `[SME VERIFY: counsel to confirm before executing]`.